**I'm tidying up IAM, and there's a service agent with role grants that showed up after we turned on `claude.googleapis.com`. Nobody on my team created it. Safe to strip its roles?**

Leave those grants in place. The service agent is created for the Google Cloud project when you enable `claude.googleapis.com`, the service that serves the API for Claude Models on Google Cloud (Anthropic managed). That's why no one remembers adding it. If you remove its role grants, Claude Models on Google Cloud (Anthropic managed) stops working in that project. Exclude this service agent from your cleanup, whether you are editing the policy by hand or with a script.